**Q: My Python `client` is set up and I'm staring at an empty file. What call makes an agent for Claude Managed Agents? I may script it from a shell later.**

Call `client.beta.agents.create(...)`. Claude Managed Agents is in beta, and the method sits under `client.beta`. This example defines a coding agent on `claude-opus-5-6` with the pre-built agent toolset, which lets it write code, read files and search the web, among other things:

```python
agent = client.beta.agents.create(
    name="Coding Assistant",
    model="claude-opus-5-6",
    system="You are a helpful coding agent.",
    tools=[
        {"type": "agent_toolset_20260401"},
    ],
)
```

For the shell version, you don't need the SDK at all, since curl and the `ant` CLI can create agents as well.